The Research Desk workshop app, built on Claude Managed Agents, is organized around a head of research agent that the user chats with. The head dispatches one filing analyst per ticker through a custom tool, which the app's own server fulfils. Each analyst delegates to sub-agent specialists, is graded by an outcome rubric, and writes what it learned into a shared memory store that persists. A scheduled deployment turns the desk into a standing weekly memo.